**Sending SDK requests to our staging host**

*Hi all, we've stood up a fake server for integration runs and I'd love for the Anthropic Python SDK to talk to it. Do I have to write a custom HTTP client for that?*

You don't need one for this. The server address is its own setting, `base_url`, on the `Anthropic` constructor:

```python
from anthropic import Anthropic

client = Anthropic(
    base_url="http://my.test.server.example.com:8083",
)
```

If you'd prefer to leave the code alone, set the `ANTHROPIC_BASE_URL` environment variable instead:

```bash
export ANTHROPIC_BASE_URL=http://my.test.server.example.com:8083
```

A custom HTTP client, passed as `http_client`, is for other things such as proxies and transports. The two can be combined in one constructor call when your test server also sits behind a proxy.